Dictation on Claude Mobile, the feature that turns spoken prompts into text in Claude for iOS and Claude for Android, is available to all Claude users. The Free, Pro, Max, Ultra, Team, and Enterprise plans all include it. One qualification concerns language: dictation works in many languages, but support for every language other than English is in beta.